Searching for music and working with genres each get a set of three tools in a Claude plugin built around Melon charts. Under the `search_` prefix sit `search_content`, `search_get_suggestions` and `search_musicstories`. Under the `genre_` prefix, the names separate main genres from sub-genres, with `genre_get_main_genres` and `genre_get_sub_genres`, and the third is `genre_get_content`. These six tools are part of the Melon plugin listed in the Claude marketplace.